# Review comments on a project delete that retries every 503

The change under review calls the Compliance API endpoint `DELETE /v1/compliance/apps/projects/{project_id}` for projects in the new projects experience. It is written in Python, and `send_delete` returns a `requests` response.

```python
while True:
    resp = send_delete(project_id)
    if resp.status_code != 503:
        break
    time.sleep(5)
```

**Comment 1: the loop can run forever.** A 503 with `error.details.error_code` set to `organization_data_location_unknown` means that Anthropic cannot establish where an organization's data is stored, so nothing was deleted. It always carries `x-should-retry: false`. A 503 with `deletion_not_run` can carry either value, and with `false` each retry gets an identical response.

**Comment 2: a fixed sleep is the wrong pace.** When `deletion_not_run` comes with `x-should-retry: true`, use exponential backoff, as the condition can last for a while.

```python
delay = 1
for _ in range(max_attempts):
    resp = send_delete(project_id)
    if resp.status_code != 503:
        break
    if resp.headers.get("x-should-retry") == "false":
        break
    time.sleep(delay)
    delay = min(delay * 2, 60)
request_id = resp.headers.get("request-id")
```

**Comment 3: do not record the project as untouched.** "The delete was not run, and nothing was deleted." describes one request. An earlier request for the project might have deleted some of its sessions.

**Comment 4: add a step after the final failure.** For either code, check whether an earlier call already deleted the project. If the content still has to be deleted, contact your Anthropic representative with the saved `request_id`.

The same handling applies to `DELETE /v1/compliance/apps/chats/files/{claude_file_id}` on a file in such a project.